`organization_type_not_supported` is the one error code specific to the List Effective Spend Limits endpoint of the Claude API, `GET /v1/organizations/spend_limits/effective`. It comes back with HTTP status 400. The endpoint reports each member's effective spend limit together with period-to-date spend, and it is supported for Claude Enterprise organizations only. Claude Console organizations are not supported by it.